**I've had leaky listeners in React before. Am I right that the Zoom plugin's recording component unsubscribes from its Video SDK events on cleanup?**

You are right. In the `RecordingControls` example from the Zoom plugin's Video SDK for Web recording guide, `useEffect` registers two handlers with `client.on` and returns a cleanup function that removes both with `client.off`. The `recording-change` handler sets the status from `payload.state`. The `individual-recording-change` handler shows the consent dialog when `payload.state === 'Ask'`. The effect's dependency array is `[client, recordingClient]`, where `recordingClient` comes from `client.getRecordingClient()`.

```typescript
useEffect(() => {
  const handleRecordingChange = (payload: { state: RecordingStatus }) => {
    setStatus(payload.state);
  };
  const handleIndividualRecording = (payload: { state: string }) => {
    if (payload.state === 'Ask') {
      setShowConsent(true);
    }
  };

  client.on('recording-change', handleRecordingChange);
  client.on('individual-recording-change', handleIndividualRecording);

  return () => {
    client.off('recording-change', handleRecordingChange);
    client.off('individual-recording-change', handleIndividualRecording);
  };
}, [client, recordingClient]);
```